**Is there a way to watch how much Priority Tier capacity we have left on the Claude API, request by request?**

Response headers show it. When a request uses `service_tier="auto"` with a model that has a Priority Tier commitment, six headers come back, giving a limit, a remaining count and a reset timestamp for input tokens and for output tokens:

```text
anthropic-priority-input-tokens-limit: 10000
anthropic-priority-input-tokens-remaining: 9618
anthropic-priority-input-tokens-reset: 2025-01-12T23:11:59Z
anthropic-priority-output-tokens-limit: 10000
anthropic-priority-output-tokens-remaining: 6000
anthropic-priority-output-tokens-reset: 2025-01-12T23:12:21Z
```

Input and output are reported separately, and in this example their reset times differ. Since service tiers are legacy and commitments are no longer sold, only organizations with an existing commitment have this capacity to track.